Batch execution for the computer use toolset (`computer_toolset_20260801`) on the Claude API has two rules. A batch is a response with several `tool_use` blocks; the application runs them sequentially in the order they appear in `content`, and it runs nothing further once one fails. The reason is dependence between steps: a `type` call enters text into whatever the preceding click focused. Stopping early does not shorten the reply, since each block that was left unexecuted still needs its own `tool_result`.